**Moving to a higher plan from a remote machine**

Chidi, a graduate student, uses Claude Code over SSH on his lab's compute server and has decided his current plan is too small for thesis season. The `/upgrade` command is the route to a higher plan tier. On his laptop it would simply open the upgrade page in his browser.

The lab server has no browser to open. In that case `/upgrade` prints the page's URL above its sign-in prompt, and Chidi can copy the address into a browser on his own computer. Printing the URL requires Claude Code v2.1.323 or later, so if no address appears he should check the version on the server, which `/status` displays.